An association's membership director is preparing for a board meeting. The board wants to know how the autumn magazine performed, whether one sponsor's contact read it, and how all the digital publications are doing together.

The Flipsnack connector for Claude reads analytics at three levels, one for each question. For a single collection, a flipbook item such as the magazine, it reports impressions, views, time spent and downloads, with an optional date range and an optional per-page breakdown. It can also read analytics for one reader of a collection. The third level gives totals for the whole account.

She asks Claude for the magazine's October figures broken down by page, then for the sponsor contact's numbers, then for the account totals. The connector's tools include `collection_get_stats`, `collection_get_reader_stats` and `user_get_stats`.